**Does the fhir-developer skill go deeper on authorization or paging anywhere? I've looked at its quick tables, but I need more detail than that.**

It does. The fhir-developer skill in Anthropic's Claude for Healthcare plugin includes four reference files for detailed guidance. For authorization, `references/smart-auth.md` covers SMART on FHIR: OAuth flows, v1 and v2 scope syntax, backend services and scope enforcement. For paging through search results, `references/pagination.md` covers the `_count` and `_offset` parameters and link relations. The other two files handle resources and Bundles. `references/resource-examples.md` holds complete JSON structures for Patient, Observation, Encounter, Condition, MedicationRequest, OperationOutcome and CapabilityStatement. `references/bundles.md` explains transaction versus batch semantics, atomicity and processing order.